**I have to pick a "concrete step" for staying thoughtful about AI this year and I'm drawing a blank. What kinds of things count?**

Lesson 8 of Claude Academy's AI Fluency for K-12 Educators course gives four examples:

- Follow trusted researchers or educator voices.
- Revisit district guidance each semester.
- Debrief your AI use with colleagues.
- Test new tools only in low-risk contexts first.

These are examples, and the exercise asks for just one step. You add it to your personal AI value document, the short draft of your intentions, principles, and boundaries for using AI. The course includes this step because it treats AI ethics and practice as ongoing work that continues as AI evolves.